`include_inherited` is a Claude Tag API query parameter that selects stored or inherited values. Java and PHP call it `includeInherited`, and C# and Go call it `IncludeInherited`. Changing it partway through paging a list returns `400`. More generally, when you pass a cursor as `page` to get the next page, all the other query parameters should stay as they were. The Claude Tag API is a beta limited to Claude Enterprise organizations.